# Zapier and AI: stages in the Claude Enterprise case study

Anthropic's case study on Zapier's use of Claude Enterprise gives a calendar date for only one of the stages below, the March 2023 hackathon. It places the others loosely in time.

**For over a decade: automation for non-technical users.** Zapier has let people without technical skills create automation workflows for repetitive tasks. Reid Robinson, its Lead Product Manager of AI, said that the company at its core is about "enabling non-technical people to build things they didn't think possible."

**March 2023: "Code Red."** Zapier paused its normal business operations and ran a company-wide AI hackathon. Its 360-person team generated 150 ideas and 60+ submissions.

**Before any company-wide Claude rollout (no date given): grassroots use.** Dozens of Zapier employees, particularly on the Marketing team, were already using Claude for personal productivity. "Many teams were very vocal about wanting access," Robinson said.

**With the AI-first culture in place: a faster pace.** The case study says that the cultural shift let teams move faster and work more strategically. Where a follow-up would once have been scheduled for next week, teams suggested meeting later the same day. CEO Wade Foster said, "Those little gains compound. They build speed, energy, and trust."

**Work under way when the case study was written.** Zapier was pursuing a platform strategy around the Model Context Protocol (MCP), which connects Claude to tools and data sources. It was creating internal MCP servers to help Claude navigate its codebase and building team-specific tools for areas like developer experience and design. It was also exploring how Claude could power more sophisticated customer-facing agents through its platform.